**Q: I vet tools for my team. What categories of content should I look for inside a Claude Code plugin?**

Sort what you find into two groups. The first is content that runs code on the machine with the user's privileges: hooks, monitors (background shell commands), mods (JavaScript that runs inside Claude Code), MCP and LSP servers, and executables in the plugin's `bin/` directory. The second is content that enters Claude's context as instructions: skills, commands, and agents. The second group deserves a read as well, because those instructions influence what Claude does with the tools it already has. A single Claude Code plugin can carry both kinds, so check both before approving it.